Teams that most needed observability insights often could not reach them, Anthropic's case study on Grafana Labs reported. The obstacle was expertise: under traditional approaches, writing queries, building dashboards and getting through complex workflows all called for deep technical skill, and the work involves millions of data points each day. This is the problem behind the natural language assistant that Grafana Labs built on Claude, Grafana Assistant.